**Claude Science pricing after the move into Claude**

Claude Science remains included in the plan after its move from the standalone app into Claude, and there is nothing separate to buy. On Pro, Max, and Ultra, its usage counts toward the same limits as the rest of Claude, and usage credits work as they did before. Team usage also counts toward the same limits, with the organization's extra usage settings still in effect. Enterprise usage is billed as before, under the organization's existing usage and spend settings.